"Where do I find my cluster's API address, and does the port matter?" asks a developer at a bike-sharing company. She runs self-hosted Claude Managed Agents on Kubernetes and is filling in `cma-values.yaml` for the egress gateway, the proxy between sandboxes and the internet.

One command prints both the addresses and the port:

```bash
kubectl get endpoints kubernetes -n default
```

The addresses belong in `egress.gateway.apiServerCIDRs`. When the printed port is something other than 443, she also sets `egress.gateway.apiServerPort`.

The rule is different if Amazon VPC CNI enforces network policy on her cluster. In that case `apiServerPort` stays at `443`, and the list needs one more entry. She runs a second command:

```bash
kubectl get service kubernetes -n default
```

She then adds the `CLUSTER-IP` that it shows to `apiServerCIDRs` as a `/32`.